The operations screen for a cooking-school booking assistant has a single gauge labeled "API load," and it counts only calls. The gauge stays green while the Claude Messages API rejects some requests with 429 errors.

One gauge is too few, because the Messages API measures three rate limits for each model class: requests per minute (RPM), input tokens per minute (ITPM), and output tokens per minute (OTPM). Exceeding any one of them returns a 429 error, even when the other two have plenty of room. An assistant that writes long class descriptions can run out of OTPM while its request count stays low.

The developer should split the gauge into three per model class and log the text of each 429 error, which describes the rate limit that was exceeded.